The address https://platform.claude.com/docs/en/release-notes/system-prompts/claude-sonnet-5-5 leads to the system prompt of Claude Sonnet 5.5. As the path indicates, the page belongs to the system-prompts part of the Claude Platform release notes. What it shows is the prompt that this model uses on claude.ai and in the Claude apps. The page is tied to one model version, Claude Sonnet 5.5, which is a legacy model now that Claude Sonnet 5.6 is the current Sonnet.